**Interface specification: activity feed for a database migration assistant on Claude Opus 5.6**

**Scope.** The assistant streams `claude-opus-5-6` responses from the Claude API with thinking `display: "updates"` and the `thinking-display-updates-2026-08-18` beta. The feed shows progress updates, the notes that Claude places ahead of tool calls.

**Requirement 1: waiting state.** The feed shows a neutral spinner while no events arrive. A gap of several seconds before an update is expected and is not an error.

**Requirement 2: creating a row.** A `content_block_start` event for a `thinking` block creates nothing, since the block begins with blank `thinking` and `signature` fields. The row appears at the first `content_block_delta` whose `thinking_delta` has text.

**Requirement 3: closing a row.** A `signature_delta` and then `content_block_stop` finish the update. Both arrive before the `content_block_start` of the tool call that the update introduces.

**Requirement 4: SQL shown verbatim.** Migration statements never come from feed rows. Update text is summarized, so it cannot be trusted to reproduce code. The assistant's tools include one that sends the user a message, and Claude uses it for anything that must be displayed exactly in mid-turn.

**Requirement 5: the Continue button.** With Resumable Messages off, a response that ends on `max_tokens`, `model_context_window_exceeded` or `stop_sequence` soon after a tool call or result can finish with a stand-in update reading `This part of the response was interrupted before it finished.` The feed then offers Continue, and the backend builds the next request in two steps:

1. It includes the assistant message with no block altered or removed.
2. It appends a `user` message in which every `tool_use` block of that assistant message has a matching `tool_result`.